**Question:** Exact `ant` CLI commands for an admin token with no workspace scope? It's for Claude organization webhooks.

**Answer:** You need the admin role in your Claude Console organization and the latest `ant` CLI. Run these in a shell that you keep for administration:

```bash
ant profile list   # note the active profile so you can switch back
unset ANTHROPIC_API_KEY

ant auth login --profile webhooks --scope "org:admin"
export ANTHROPIC_AUTH_TOKEN=$(ant auth print-credentials \
  --profile webhooks --access-token)
```

Two things differ from the standard admin sign-in: `--scope "org:admin"` replaces `--admin`, and both commands use a separate profile name, here `webhooks`. Unset `ANTHROPIC_API_KEY` first, because the SDK and the CLI prefer that key over the token while it is set.

This profile holds only `org:admin`, so it can't call Claude or run your usual commands. Switch back to your earlier profile when you finish.